**Q: Would a system prompt tweak help Claude cope when text precedes an async tool's late result? We keep seeing `` `tool_result` blocks must come before other content ``.**

Prompting has no effect on it, because Claude never receives the request. The Messages API returns this error before it calls Claude, as a 400 `invalid_request_error`. The trigger is structural: other content, such as text or an image, is positioned ahead of a late result, which is a `tool_result` sent for an async call after its running result.

The repair belongs in the code that assembles `messages`. If the content shares a `user` message with the late result, put the `tool_result` blocks ahead of it. If it sits in its own `user` message just before, move it after the results or drop it, since consecutive `user` messages are merged.